**Decision guide: controlling folders, GitHub tools, skills and plugins in Claude Desktop**

Administrators of Claude Desktop choose among several managed configuration keys depending on what they want to control. Four common goals follow.

**The goal is a reference folder that Claude should not modify.** Set the `mode` subfield of that folder's `allowedWorkspaceFolders` entry to `ro`. The subfield `allowedWorkspaceFolders[].mode` was added in v1.26832.0 (2026-08-06). Its reach differs by surface: Cowork treats the folder as read-only, whereas Code enforces the setting for file tools only.

**The goal is GitHub access with read tools only.** Use the built-in `github` server that v1.25927.0 (2026-08-04) added to `managedMcpServers`, the list of MCP servers that an administrator manages. Set `server` to `github` and provide the client ID of your own GitHub OAuth app, which must have the device flow enabled. The `readOnly` subfield offers read tools only. The `toolsets` subfield selects which toolsets load, and `host` directs the connector to a GitHub Enterprise Server instance.

**The goal is to decide whether users may create their own skills.** The boolean `skillCreationEnabled` ("Allow user-created skills") also dates from v1.25927.0. That is its MDM key name for plist or registry deployment. In a local JSON file or in remote configuration from a bootstrap server, it sits under `workspace`:

```json
{
  "workspace": {
    "skillCreationEnabled": false
  }
}
```

**The goal is to distribute organization plugins.** Prefer `allowedPluginMarketplaces`. The alternative, `organizationPluginsUrl`, was deprecated in v1.25927.0 and removed from the configuration reference. It was still honored after that release, so an existing deployment kept working.